Two configuration mistakes on a Claude API OpenTelemetry destination have recognizable delivery errors. Getting the path wrong in the **OTLP endpoint URL** or the **Traces endpoint URL** is the likely cause of an HTTP error with status 404. Supplying an incorrect authentication header for your observability platform is the likely cause of an HTTP error with status 401 or status 403.